# Reading an `/analyze-bond-rv` report: questions and answers

**What produces the report?**
It comes from the `/analyze-bond-rv` command of the partner-built LSEG Financial Analytics Plugin, found in the anthropics/financial-services GitHub repository. The command assesses the relative value of one or more bonds by joining pricing analytics with yield curve context, credit spread decomposition and rate shock scenarios.

**Which parts does it contain?**
There are four standard parts: a bond summary table, a spread decomposition, a scenario P&L (profit and loss) table and a rich/cheap assessment. When the user provided a benchmark bond, a side-by-side comparison is added.

**What is in the spread decomposition?**
It shows the G-spread, the credit spread and the residual. The G-spread is the bond's spread over the risk-free yield curve, and the credit spread is read from the credit curve.

**How does the residual indicate rich or cheap?**
The residual spread is what remains after the credit curve spread at the matching maturity is subtracted from the bond's G-spread. Its sign carries the verdict. A residual above zero marks the bond as cheap, while one below zero marks it as rich.

**Where do the scenario figures come from?**
The command tells Claude to call the `yieldbook_scenario` tool with parallel rate shifts, in which rates move by the same amount across the curve. Five shifts are specified in basis points (bp): two downward (-100bp and -50bp), one unchanged case (0bp) and two upward (+50bp and +100bp). Claude is to extract both the price change and the P&L under each scenario.